While trialing a new monitoring vendor, a developer at a weather-alert service planned to build a small relay that copies Claude traces to both the old tool and the new one. The relay isn't needed.

In the Claude API, each observability platform is registered as a telemetry destination, which holds its OTLP endpoint, its credentials and the workspaces it covers. The API sends OpenTelemetry spans to every enabled destination that covers the workspace where the request or Managed Agents session runs. If two enabled destinations both cover the alerts workspace, both receive its spans.

An organization admin adds a second destination for the new vendor in the Claude Console and sets its **Workspaces** to include the alerts workspace, leaving the first one as it is. Both conditions matter: the destination must be enabled, and it must cover that workspace.